**We've got Claude Tag Bundles on the workspace and on individual channels, with overlapping host rules. Who wins a conflict?**

The level decides first. When several domain entries (allow or block rules for hosts) or credentials match the same request, the order of precedence ranks a channel's Bundles ahead of its workspace's Bundles. Among matches at the same level, a block entry wins.

Two cases show the difference. If one Bundle on a channel allows `uploads.example.com` and another Bundle on that channel blocks it, the block wins. If the workspace's Bundle blocks the host and the channel's Bundle allows it, the channel's Bundle ranks ahead, so its allow entry takes precedence. You can manage these entries through the Claude Tag API, a beta that only Claude Enterprise organizations can use.